**When Claude Code on WSL reads `/etc/claude-code`**

Out of the box, `/etc/claude-code` is the only place Claude Code on WSL looks for managed settings. After an administrator enables Windows inheritance, that directory becomes a fallback: `/etc/claude-code/managed-settings.json` and the contents of `/etc/claude-code/managed-settings.d/` are read only if there is no Windows admin document. Claude Code running natively on Windows is unaffected either way. The Boolean behind this behavior is `wslInheritsWindowsSettings`, which is `false` unless set:

```json
{"wslInheritsWindowsSettings": true}
```